**Why `Cmd+f` finds nothing in a fullscreen Claude Code session**

Your terminal's `Cmd+f` and tmux search come up empty because fullscreen rendering, a research-preview mode of the Claude Code CLI, draws on the alternate screen buffer, and those tools only look at native scrollback. You can hand the text back to the terminal temporarily: open transcript mode with `Ctrl+o`, then press `[`. Every message lands in scrollback with tool output expanded, ready for native search, selection, or tmux copy mode, though long sessions can stall briefly first. Leaving with `q` or `Esc` brings fullscreen back and ends this state; a later `Ctrl+o` begins anew.